The office of a piano-tuning business runs on Windows, and the owner's son wants the booking agent to execute its tools there and remember each instrument's quirks between visits. That memory feature, called memory stores in Claude Managed Agents, has a platform limit in self-hosted environments: it works only on POSIX hosts, meaning Linux or macOS. A case-sensitive filesystem is recommended on whichever of those is chosen. On such a host, the SDK worker `EnvironmentWorker` downloads each store under `/mnt/memory/` and syncs it with Anthropic; the Python, TypeScript or Go SDK is required. Self-hosted stores are not available on Claude Platform on AWS or Claude Models on Google Cloud (Anthropic managed). If no POSIX machine is on hand, an environment with `config.type: "cloud"` has Anthropic run the container and mount the stores instead.